An agent that fixes typos in a recipe website's code downloads the project fine and edits the files, but it cannot send its changes back to GitHub. The developer generated the credential quickly and picked the narrowest access offered.

The permission level is the thing to check. In Claude Managed Agents (beta), a `github_repository` session resource clones a repo using its `authorization_token`, a GitHub Personal Access Token (PAT). For fine-grained PATs, `Contents: Read` allows cloning only. `Contents: Read and write` is the level for pushing changes and creating pull requests.

She should issue a fine-grained PAT with `Contents: Read and write` and pass it as `authorization_token`. An agent that only reviews code can stay on `Contents: Read`. Generating pull requests additionally needs GitHub MCP server access, since the resource itself gives filesystem and git access only.